**Q: I assumed `get_context_usage()` just reads a local counter. Does it call the API, and would my cost tracker notice?**

It does call the API, and a tracker that reads the message stream won't notice. When you call `ClaudeSDKClient.get_context_usage()` in the Claude Agent SDK for Python, Claude Code builds the `ContextUsageResponse` payload by sending several requests to the token-counting API. Those requests don't appear in the message stream, so cost tracking based on the stream never sees them. On the Anthropic API, token counting isn't billed, which means the missing requests leave no charge out of your stream-based totals there. That no-billing statement is specific to the Anthropic API.